**I'm a solo practitioner juggling a dozen clients, and I worry about facts from one case bleeding into another. Does Anthropic's litigation-legal plugin do anything about that?**

It addresses that worry with matter workspaces. In the litigation-legal plugin from anthropics/claude-for-legal, a matter workspace keeps the context of one client or engagement separate from every other. The `matter-workspace` skill is written for multi-client practitioners in private practice, whether solo, small firm or large firm, and it starts from the rule that "Context from one must not leak into another." The skill calls itself "the thin file-management layer that makes that true." Its work is creating, listing, switching, archiving and detaching per-matter folders.